While closing out a client project, Farid, a consultant, notices that the hostname of the project's MCP tunnel is scattered through old configuration files and wiki pages. He worries that once the tunnel is retired, the name could be handed to someone else's tunnel and those stale references would point at a stranger.

That cannot happen. A tunnel's `domain`, the Anthropic-assigned hostname such as `a1b2c3d4.tunnel.anthropic.com`, is globally unique and never reused, even after the tunnel is archived. When Farid calls the Claude Admin API's beta endpoint `POST /v1/organizations/tunnels/{tunnel_id}/archive`, the hostname is retired and never re-allocated.

The rule binds Farid too: he cannot get that hostname back, because archival is irreversible. This Admin API endpoint is deprecated, and new integrations should use `/v1/tunnels` on the Claude API.